**Q: If I keep the sample data sharing paragraph from the clinical-trial-protocol skill's template, we're only promising to register on ClinicalTrials.gov, nothing about results?**

You would be promising more than registration. The example text in `FDA-Clinical-Protocol-Template.md` (clinical-trial-protocol skill, Anthropic's anthropics/healthcare repository) says the trial will be registered at ClinicalTrials.gov and that its results information will be submitted there too. It also states that every attempt will be made to publish results in peer-reviewed journals. Finally, other researchers may request study data "x years after the completion of the primary endpoint" by contacting a person, awardee institution or data repository. Both the number of years and the contact are placeholders that you fill in when customizing the paragraph.